On a headless Linux server, in an SSH session, or in most containers, no desktop notification daemon is present, and a Claude Code desktop alert depends on one. A missing command is a separate problem, solved by installing `libnotify-bin` on Debian and Ubuntu or the equivalent package on other distributions. Both conditions concern the command that the Linux `Notification` hook runs:

```bash
notify-send 'Claude Code' 'Claude Code needs your attention'
```

When no alert appears, first test directly with `notify-send 'Claude Code' 'test'`.